The customize skill of the regulatory-legal plugin, in Anthropic's claude-for-legal repository, names three safeguards as load-bearing and tells Claude not to remove them: `[verify]` tags on cited regulations, source attribution on feed pulls, and the `[review]` flag on gap triage. The materiality threshold, which filters the regulatory digest, is treated differently and can be adjusted. Claude is to warn the user if the threshold is being lowered toward the point where the digest becomes noise.